**A pairing session on streamed citations in the Claude API**

Two developers are adding streaming to a study assistant that sends documents to the Messages API with citations enabled.

**Ines:** I listed the event types in a cited stream and found none devoted to citations.

**Marek:** None exists at the event level. A citation travels in a `content_block_delta` event, the same type that carries text. You tell them apart by `delta.type`: `text_delta` for words, `citations_delta` for a citation.

**Ines:** What order should I expect?

**Marek:** One example runs `message_start`, `content_block_start`, a `content_block_delta` with a `text_delta`, another with a `citations_delta`, `content_block_stop` and finally `message_stop`. This is the citation event's data, abbreviated:

```sse
event: content_block_delta
data: {"type": "content_block_delta", "index": 0,
       "delta": {"type": "citations_delta",
                 "citation": {
                     "type": "char_location",
                     "cited_text": "...",
                     "document_index": 0,
                     ...
                 }}}
```

**Ines:** The key is `citation`, with no final s.

**Marek:** Yes, and each delta holds exactly one. You add it to the `citations` list of the `text` block that is streaming at that moment. The `index` on the event tells you which content block that is.

**Ines:** Can I skip the bookkeeping and keep one big string?

**Marek:** You would lose the link between claim and evidence. A cited answer is divided among several `text` blocks in `content`. A block that states a supported claim, such as "the sky is blue", has a `citations` array. A connecting block such as " and " has no `citations` field at all.

**Ines:** Then my renderer has to accept blocks that finish without any citation attached.

**Marek:** Right. Print those as ordinary text.